The WisdomAI plugin's listing in the Claude marketplace names five ways to use WisdomAI in Claude. A user can ask questions of governed business data, follow up in the same line of analysis, and investigate an open-ended question end to end. A user can also trace an answer to its definitions and sources, and see what data and metrics are available to them.